**Intended destination of a Beta MCP extension**

The intended destination is a statement that each Beta extension of the Model Context Protocol (MCP) makes about where it is headed. It has two possible values. Stable means remaining an extension and entering the Stable lifecycle stage. Core means promotion into the core MCP specification. The destination isn't final, since it may change while the extension is in Beta. MCP Tasks is an example, listed as Beta with Core as its destination.